In the Studytote plugin for Claude, exam-prep is the skill that builds an exam revision plan and practice questions. According to the plugin's listing in the Claude plugin marketplace, it draws both from the student's own syllabus, lecture notes and weak topics. The skill is meant to be used when a student mentions an upcoming exam, midterm, final or quiz.